**After a possible breach of the Kubernetes cluster that runs our research preview MCP tunnel (Claude Enterprise, Beta token shown), our Owner revoked every active Tunnels API key. My manager thinks that closes the incident. Is she right?**

Revoking the keys was only the opening step. When a cluster, a host or an Owner's account could be exposed, and the tunnel's page shows a **Beta token** or says "Use connect tokens for this tunnel", the next step is the procedure for responding to a compromised MCP tunnel. That procedure already includes the check of each tunnel.

Consider also whether a Tunnels API key could itself have been exposed. If so, the key case follows afterward, and it begins by treating each tunnel's Beta token as exposed, which means an Owner rotates it.